Hiro, an engineer at an architecture firm, has confirmed that his agent's memory container exists on Amazon Bedrock: he fetched it by ID and saw its name come back. Now he wants a session of his drafting assistant to have that container, and he is unsure where the connection is made.

In Claude Managed Agents, which is in beta on Amazon Bedrock, the container is a memory store, a named container for agent memories whose ID begins with `memstore_`. A memory store is attached to a session through the session's `resources[]` array, so that array is where Hiro adds it. The call he already made, `GET /anthropic/v1/memory_stores/{memory_store_id}`, retrieves the store and returns a `BetaManagedAgentsBedrockMemoryStore` object; attachment is what `resources[]` is for.